A graduate student returns to her workstation after a long afternoon away and sees that her phone no longer reaches the coding session. The terminal shows a disconnect with this text:

```text
could not reach the Remote Control server for about 30 minutes
```

The message comes from Remote Control, the Claude Code feature that lets claude.ai/code or the Claude mobile app drive a session running on her own machine. It appears when presence heartbeats have been failing and an interactive session disconnects as a result.

The fix is one command. In the interactive Claude Code session, she runs:

```text
/remote-control
```

That reconnects the session so she can reach it from her phone or browser again.